**Q: Sent a question from my laptop's Claude Code session to a session on my workstation. It arrived, but the Claude over there can't answer. Why?**

Your laptop session most likely wasn't connected to Remote Control when Claude sent the message. In Claude Code cross-session messaging, a message to a session on another of your machines carries a reply address only if your own session is connected to Remote Control before the send. Without that connection the message is one-way: the receiving Claude gets the text and the sender's name, but no reply address, so it has no way to answer.

Connect the laptop session to Remote Control first, then ask Claude to send the question again.